**Identifiers and labels in Security posture controls**

Anthropic's Compliance API reports an organization's Security posture results as a list of controls, each one a security setting or practice with a result. Some fields on a control are meant for programs and others are meant for readers.

The field to build on is `id`. A value such as `sso_enabled` or `oauth_conditional_access` names the same control in every organization and never changes. Its companion `display_name`, for example "Single sign-on (SSO)", is English text for people, and its wording may be revised.

The same caution applies to `current_value` and `desired_state`. Strings such as "On" and "Off" are English display text, so a program should not branch on them. When code needs the actual value, it takes the control's `setting_name` and finds the entry with that `name` in the effective settings of the same organization. Three cases need handling:

- `setting_name` is `null`, because the control reads no entry in the effective settings.
- The lookup finds no matching entry.
- Two controls point to one `setting_name`, which makes it unsuitable as a unique key.

A third kind of field is `section`, which places each control in a group. There are 10 values:

1. `identity_access`
2. `data_privacy`
3. `capabilities`
4. `connectors_integrations`
5. `chats_desktop_mdm`
6. `cowork_admin_console`
7. `cowork_desktop_mdm`
8. `claude_code_admin_console`
9. `claude_code_managed_settings`
10. `healthy_adoption`

This list is open to additions. A program that meets an unfamiliar `section` value should treat it as one more section in its own right.